**`ownerReferences` on a Claude Code runner's Secret**

`ownerReferences` makes an on-demand runner's Kubernetes Job the owner of the Secret that holds the secret the runner starts with, so Kubernetes deletes both together. For self-hosted Claude Code runners behind the Agent Proxy (public beta), the `spawn-runner` hook, which starts each runner, creates the Job first. It then generates the Secret's manifest:

```bash
kubectl create secret generic <name> --from-file=environment-secret=<file> --dry-run=client -o json
```

The hook adds the Job to `ownerReferences` in that output and pipes the result to:

```bash
kubectl -n claude-runners create -f -
```

Set the owner before the Secret is created.